**Q: My script calls `claude -p` repeatedly with `--resume`. Will web searches add up across runs until I hit the session limit?**

They won't accumulate. In Claude Code's non-interactive mode (`-p`) and in the Agent SDK, the WebSearch limit applies per turn instead of per session. A turn begins with a message you send and ends when Claude finishes responding.

The limit resets when you send the next message after that, or when you start a new `claude -p` run. Using `--continue` or `--resume` doesn't prevent the reset.

If a single turn needs more searches, raise `CLAUDE_CODE_MAX_WEB_SEARCHES_PER_SESSION` or set a refill rate, in calls per hour, with `CLAUDE_CODE_WEB_SEARCH_REFILLS_PER_HOUR`.